Returning from leave, an architect wants everything from the design review she missed: the summary, the recording, the sketches on the whiteboard and any shared documents, all from one request.

On the main Zoom MCP server bundled with the Zoom plugin in anthropics/knowledge-work-plugins, `get_meeting_assets` serves as a read-only meeting asset hub. For one meeting it retrieves the summary, recording, whiteboards, Zoom Docs and related artifacts, under the verified scope `meeting:read:assets`. Its single required parameter is the string `meetingId`, which accepts a numeric meeting number or a UUID; the schema prefers the UUID when one is available.

```json
{ "meetingId": "<meeting UUID>" }
```

One caution comes from the live schema: UUID-style values may require double encoding when they contain `/` or `//`.